Version 1.10.0 of the `ant` CLI, Anthropic's command-line tool, came out on 2026-05-28. It added API support for the `claude-opus-4-8` model, for mid-conversation system blocks and for the `usage.output_tokens_details` field. An earlier Opus model, `claude-opus-4-7`, had been added in version 1.2.0 on 2026-04-16, about six weeks before.